Marcus teaches evening programming classes and has written a short PHP script showing how to send a first message to Claude. He'd like to contribute it to the official library, but he has heard that most of that codebase is machine-produced, and he wants a place where his file will be left alone.

That place is the `examples/` directory of anthropics/anthropic-sdk-php, the repository for the Anthropic SDK for PHP. Most of the SDK is generated code, and hand edits to it may lead to merge conflicts with the generator's changes. CONTRIBUTING.md sets this one directory apart: "The generator will never modify the contents of the `examples/` directory."

Because the generator doesn't touch those files, everything in `examples/` can be freely edited or added to. Marcus can add his script there or improve an existing example.